One storage field on the form is labeled optional, so an engineer configuring a newspaper's internal fact-checking assistant plans to skip it. He has already chosen a bucket in the field above and sees no reason to pick it twice.

The field is **Safety Case and Transcript storage**, and Enterprise Frontier Safeguards (EFS), in beta on Claude Platform on AWS, requires a bucket there whatever the label in the Claude Console says. It sets where Anthropic sends Transcripts and Safety Cases for your team to read. Left empty, the save might fail, or Anthropic Human Review (review of prompts and responses by a small, specialized Anthropic team) might stay on.

On the workspace's Data retention page, he selects his bucket under this setting as well as under **Sealed Safety Data storage**, then saves. If the Claude Console doesn't show **Safety Case and Transcript storage** at all, he contacts his Anthropic account team before saving.